The value `2026-10-21` appears as a header in the Claude API reference's example request for fetching one RBAC (role-based access control) Group:

```bash
curl https://api.anthropic.com/v1/organizations/rbac_groups/$RBAC_GROUP_ID \
    -H 'anthropic-version: 2026-10-21' \
    -H "Authorization: Bearer $ANTHROPIC_API_KEY"
```

The header carrying it is `anthropic-version`, which Get RBAC Group defines as an optional string rather than a required one. Only Claude Enterprise organizations can call this beta organization endpoint.